In a robotics lab, a graduate student named Jonas has built a small Model Context Protocol (MCP) library for one narrow use. He updates it between experiments and cannot promise release dates.

His project matches Tier 3, "Experimental," in SEP-1730, the MCP SDK tiering proposal created on 2025-10-29. This tier is for early-stage or specialized SDKs. It carries no feature completeness guarantees, no stable release requirement and no timeline commitments for updates. A Tier 3 SDK may focus on specific use cases or experimental features, and niche implementations may remain at this tier.

Anyone who adopts Jonas's library should expect exactly that: features may be missing, and updates follow no schedule. The proposal still has all SDKs undergo conformance testing, though Tier 3 has no minimum score. SEP-1730 is a Final, historical record, and the current MCP specification governs later changes.